# Code review: closing an MCP subscription at server shutdown

This review covers a Model Context Protocol (MCP) server that implements specification version 2026-07-28. At shutdown it answers an open `subscriptions/listen` request, the call that opened a client's long-lived notification stream. The submitted response was:

```json
{ "jsonrpc": "2.0", "id": "listen-1", "result": {} }
```

**Blocking: the result is too empty.** A `SubscriptionsListenResult` requires `resultType`, a string, and `_meta`, a `SubscriptionsListenResultMetaObject`. Only apart from those two fields is the body empty.

**Blocking: add `resultType`.** Clients use it to determine how to parse the result, and servers on this version MUST send it. The rule that a client MUST read an absent `resultType` as `"complete"` exists for backward compatibility with servers on earlier protocol versions, so it does not excuse this server.

**Blocking: add the subscription key.** `SubscriptionsListenResultMetaObject` extends `ResultMetaObject` with one required key, `io.modelcontextprotocol/subscriptionId`. Any further key placed in this `_meta` is subject to all the key naming rules of `MetaObject`.

**Recommended: identify the server.** `io.modelcontextprotocol/serverInfo` is optional, but servers SHOULD include it on every response unless specifically configured not to. It follows the `Implementation` schema, where `name` and `version` are required and the other fields are optional.

Revised response:

```json
{
  "jsonrpc": "2.0",
  "id": "listen-1",
  "result": {
    "resultType": "complete",
    "_meta": {
      "io.modelcontextprotocol/subscriptionId": "listen-1",
      "io.modelcontextprotocol/serverInfo": {
        "name": "ExampleServer",
        "version": "1.0.0"
      }
    }
  }
}
```